# Decision guide: choosing a log stream and key in Claude for Government

Claude for Government has two log streams that are easy to confuse, and they answer different questions.

**If you need a record of administrative activity**, such as sign-ins, role changes, key creations and seat assignments, use the Compliance API. It is a read-only HTTP endpoint that your tools poll for audit events.

**If you need per-session tool and telemetry events**, use the OpenTelemetry export from the Claude applications. It is a separate stream: you set **Telemetry endpoint** on the Config page, and the events go to the collector you name there.

**If you need what users wrote or uploaded**, the Compliance API is the wrong tool. It returns governance and audit events only. Conversation content, files and anything typed into Claude are not part of its responses.

**If your SIEM is Splunk**, plan to run a polling job, because no dedicated Splunk add-on exists. The reference implementation for a Splunk HTTP Event Collector job is a scheduled worker that polls the Compliance API, forwards each event, and keeps a time watermark marking where the next run begins.

**If you are choosing where to create the Compliance API key**, match the portal to the events you want. A key from the organization admin portal covers that organization alone. A key from the tenant admin portal covers every organization in the tenant plus tenant-level activity. The two portals count keys separately: the tenant admin portal allows 50 active keys, whatever those keys read, and that limit is independent of each organization's own limit.